`handoff_request` is what a named agent emits in its output when it needs another agent in the Claude Managed Agent templates of Anthropic's `anthropics/financial-services` repository. Named agents never call each other directly. Instead `scripts/orchestrate.py`, or the firm's own Temporal, Airflow or Guidewire event bus, routes the request to the target session as a new steering event, a message that directs that session. The reference script `orchestrate.py` hard-allowlists targets and schema-validates payloads, and its header comment sets out the threat model.